A new postdoc in a single-cell lab has copied cell type names from an annotated atlas onto her own unannotated samples. The results look off, and she wants a short list of known failure patterns to compare against before rerunning anything.

The scvi-tools skill in Anthropic's bio-research plugin has one. Its reference file `label_transfer.md` covers label transfer with scANVI, in which a model trained on annotated reference data predicts cell types in query data. The file's troubleshooting table lists four issues, each with a cause and a solution:

- Many low-confidence predictions: the query has novel cell types, so annotate those cells manually.
- Wrong predictions: the reference doesn't match the tissue, so use a tissue-appropriate reference.
- Gene mismatch: gene naming differs, so convert gene IDs.
- All same prediction: the query is too different, so check data quality and try a different reference.

She finds the row matching her symptom and applies its fix.